Priya sells kitchen goods online and spends her mornings looking up search terms, checking how her advertising performs and watching where her products rank. She would like to ask about all of this in the same place where she already works with Claude.

Helium 10 has a listing in the plugins section of the Claude marketplace, at claude.com/marketplace/plugins/helium-10, with the line "Access your Helium 10 data directly in Claude." The plugin lets her query keyword and ASIN data, analyze campaign performance and profitability, and extract insights from her listings and rank tracking. The listing has an "Add to Claude" link, which opens in a new tab. Priya needs an active Helium 10 Diamond plan to use it, because lower-tier accounts are not supported.